A yoga studio owner with accounts in Zoho Books asks how much money is in the bank, and whether the report can show each deposit and withdrawal from this year.

The balance is available and the movements are not, according to the report-builder skill in Anthropic's Small Business plugin. Cash position comes from `list_bank_accounts`, reading `current_balance` for each active account. There is no bank-transaction feed: Zoho Books gives balances only, along with an `uncategorized_transactions` count per account.

For "this year", the skill relies on the organisation record from `get_organization`, which supplies `country_code`, `currency_code` and `fiscal_year_start_month`. Period references therefore resolve against the studio's own year end.